**My report has a row per project and cost code. Finance only wants one number per code. Do I have to sum it myself?**

The Usage and Cost Analytics API can do it. A request grouped by both `claude_project_id` and `tags.claude_project[cost_code]`, where `cost_code` is the key of a project tag (a label on a claude.ai project), changes shape when you remove one value:

```python
# One total per tag value
group_by=["tags.claude_project[cost_code]"]

# One total per project
group_by=["claude_project_id"]
```

Those are the `group_by` arguments for `client.beta.organization.analytics.cost.list` in the Python SDK. Your case is the first one. If you instead want just the rows belonging to a single project or a single code, add a project or project tag filter to the request. This grouping is in beta and offered only to Claude Enterprise organizations with access to project tags.